**Q: I extract invoice fields with Claude Sonnet 5.6. Some invoices have no due date, and those requests fail the schema however often I retry. What should change?**

Change the schema. With Claude API structured outputs, every possible reply needs a place in the JSON schema, so allow `null` wherever the prompt allows a missing value:

```json
"due_date": {"type": ["string", "null"]}
```

On Claude Opus 5.6 and Claude Sonnet 5.6, output that never matches the schema ends with `stop_reason: "schema_enforcement_failed"`. Resending rarely helps when the input lacks a required value or is a case the schema can't express. If the due date must stay mandatory, log requests like these or pass them to a person.